Hermoso, a plugin in the Claude marketplace, includes social publishing and creator work among the tasks it supports. Its listing states that a user can publish and schedule their own posts and run creator campaigns from Claude. Two of the plugin's named connections, Social Scheduler and Creator Campaigns, carry names that match these tasks.